**Q: Our MCP extension prototype works. What does it take to get it to Beta, and can we submit the proposal now and write the code afterward?**

You can't get it reviewed without code. At least one reference implementation in an official SDK must exist before your SEP, the proposal filed in the main Model Context Protocol repository, can be reviewed.

The path runs like this. Create a SEP of type Extensions Track, following the standard SEP guidelines, and say in it whether the extension is meant to become Stable or be promoted to Core. Build the reference implementation. The Core Maintainers then review the SEP, and their decision on inclusion is final. After acceptance, open a PR moving the extension to `specification/beta/` in an `ext-` repository, which a Core Maintainer approves.